**First call after a self-written summary, in Python**

An agent on `claude-opus-5-6` began with a 128,000-token advisory allowance, and its code has just dropped messages worth 45,000 tokens in favor of a summary. The next call through the Anthropic Python SDK should resume at 83,000. Only removed messages count toward the 45,000, and the client tracks that number itself. The result is passed as `remaining` in `task_budget`, a Claude API beta feature.

```python
tokens_spent_so_far = 45000

with client.beta.messages.stream(
    model="claude-opus-5-6",
    max_tokens=128000,
    output_config={
        "effort": "high",
        "task_budget": {
            "type": "tokens",
            "total": 128000,
            "remaining": 128000 - tokens_spent_so_far,
        },
    },
    messages=messages,  # the compacted history
    betas=["task-budgets-2026-03-13"],
) as stream:
    response = stream.get_final_message()
```